**JSON command pattern in the Zoom plugin's Windows Video SDK example**

The JSON command pattern is the approach recommended for structured data by the Windows command channel example in the partner-built Zoom plugin, part of Anthropic's knowledge-work-plugins repository. The command channel is the Zoom Video SDK feature for exchanging custom messages between session participants. Under this pattern, the code includes `<json/json.h>` and places every message inside a root object with two fields, `"type"` and `"data"`.

```cpp
#include <json/json.h>

Json::Value root;
root["type"] = type;
root["data"] = data;
```